**Can I add up `chats_count` to get total project chats?**

*For a Claude Enterprise usage report I want to sum `chats_count` over all projects from the Compliance API. Any catch?*

The field counts different things depending on the project. A classic project bundles chats. A project in the new projects experience (`is_coordinated` is `true`) is one ongoing conversation in which Claude coordinates related work and starts a thread for each task, and it holds remote sessions instead of chats. For that kind, `chats_count` is the number of sessions, and it counts only up to 5,000. A plain sum would therefore mix chats with sessions and could undercount very large projects. Total the two kinds separately.